"Choosing the right model" is a Claude Platform guide, available at https://platform.claude.com/docs/en/about-claude/models/choosing-a-model, that describes how to weigh three factors: capabilities, speed, and cost. The current lineup shows why the factors have to be balanced. Claude Sonnet 5.6 has Fast comparative latency at $2 input and $10 output per million tokens, while Claude Opus 5.6 has Moderate latency at $4 and $20. The guide treats selecting a model as a matter of weighing all three considerations.